**We plan to save leaf hashes from our Access Transparency log for a long time. Can a later format change invalidate them?**

It can't. Once a leaf is written to the transparency log (currently in beta), it never changes and never re-hashes, and it keeps its version for good. Format evolution happens through the schema-version byte at the front of each entry: new fields, new event types, and rule changes all ship under a new version byte and leave existing leaves untouched. A hash you computed for a version `0x01` leaf remains that leaf's hash after your log moves on to `0x02`. One consequence affects your verifier: a single log can contain leaves of more than one version, so keep the code for older versions when you add a newer one.